The standard read set is the group of Microsoft Graph scopes that the local Microsoft 365 connector for Claude Desktop requests at sign-in when its `managedMcpServers` entry has no `scope` field. It contains ten scopes:

- `User.Read`
- `Mail.Read` and `Mail.Read.Shared`
- `Calendars.Read` and `Calendars.Read.Shared`
- `Files.Read.All`
- `Sites.Read.All`
- `Chat.Read`
- `OnlineMeetings.Read`
- `offline_access`

Write scopes and the optional read scopes, such as `People.Read`, are not part of this default.